**Telling a spent refresh token from one that is still good**

When a scheduled token refresh fails for a Claude Platform Linked billing customer (OAuth, beta), the caller needs to know whether the refresh token may go out again. Anthropic's Python sample answers through the exception type. A refusal that leaves the token usable surfaces as `httpx2.HTTPStatusError`. A token that must stay unsent, because resending could cost the customer's link, surfaces as `RefreshOnHoldError`, which should never trigger another attempt.

```python
try:
    token, expires_at = refresh_connection(connection_id)
except httpx2.HTTPStatusError:
    ...  # refused; the refresh token is kept
# Don't catch RefreshOnHoldError to try again.
```

`refresh_connection()` is the sample's refresh function.